**Keep the error handling after adding a backup model**

A team hoping that a backup model will absorb traffic spikes on the Claude Messages API needs to know what the backup responds to. When the first model is rate limited, the rate limit error is returned. The same goes for an overloaded model or a server error: the app sees the usual error, and the models set in `fallbacks` are never called. Code that handles those errors is therefore still needed. Only a safety classifier's refusal starts server-side fallback, the beta feature that `fallbacks` enables.